An organization that needs to work through review cases, read Anthropic's notices, or look at a flagged message does all three through one group of routes in the Claude platform's beta Compliance API. Cases, notices and items are the three resource types, reached at the subpaths `/cases`, `/notices` and `/items`. Together they make up the Review endpoints, whose shared base path is `/v1/compliance/review`.

```
GET /v1/compliance/review/cases/{case_id}
GET /v1/compliance/review/notices/{notice_id}
GET /v1/compliance/review/items/{item_id}
```